Claude artifacts, the standalone outputs such as docs, decks and dashboards, turn out better with four habits. Ask for the deliverable, not just the content: "Summarize our Q3 results" gets a chat reply, while "turn our Q3 results into a one-page doc for the leadership team" gets an artifact (docs need a paid plan). Be specific about the features wanted. Describe the end user so that Claude makes appropriate design choices. Build on work already done, since the best artifacts come at the end of a conversation, when Claude already understands the problem.